**The two browser trips in Claude Platform OAuth**

A person who approves an app in Claude Platform OAuth travels out to `auth.claude.com` and then back to the product. Claude Platform OAuth is a Beta Service, so its endpoints, parameters, and behavior can change. Its authorization code flow comes from OAuth 2.0 (RFC 6749), the same standard that governs its token endpoint and its error responses.

Both trips depend on the OAuth app. In Claude Platform OAuth, that term means a registration kept in your Claude organization (your company's organization account with Anthropic) that tells `auth.claude.com` which product is asking. The registration holds a client ID, a name, a logo, a homepage, and redirect URIs.

*The trip out.* For Linked billing, the back end has to make a pushed authorization request (PAR, RFC 9126) before the browser goes anywhere. It sends the authorization parameters to `https://auth.claude.com/v1/oauth/par` and receives a `request_uri`, which is then used in the browser redirect. The approval page is `https://auth.claude.com/oauth/authorize`. When a `request_uri` has expired or was used before, `auth.claude.com` shows an error page and doesn't redirect the browser, and the app starts over with a new pushed authorization request.

*The trip back.* Each time `auth.claude.com` redirects to your app, the redirect includes an `iss` parameter. This is authorization server issuer identification, defined in RFC 9207, and it covers failed redirects too. An error arrives on your redirect URI as four query parameters: `error`, `error_description`, `state`, and `iss`. The error values are standard RFC 6749 errors such as `access_denied` and `server_error`, with one exception, `user_profile_already_linked`.